A wedding photographer who works for himself wants to know what happens between asking "how much do I owe this quarter?" and getting a number. Anthropic's Small Business plugin, in the GitHub repository anthropics/knowledge-work-plugins, has a skill called tax-season-organizer that includes a worked example of a quarterly estimated tax calculation. Its subject is a made-up sole proprietor, Sarah, a freelance graphic designer asking about Q2.

The example follows four steps:

1. Pull the year-to-date profit and loss statement (P&L) from QuickBooks.
2. Ask about prior estimated payments.
3. Calculate the estimate.
4. Deliver a summary.

The first two steps gather the inputs for the third: Sarah's net ordinary income of USD 35,500 and her USD 2,000 April payment. The photographer should note that the final summary is labeled "For review by your accountant" and "Not tax advice".